**Fallback credit body match: what a body diff can miss**

The body match in Claude's fallback credit beta (`fallback-credit-2026-07-01`) checks a retry against the refused request that its token came from. It can fail while the bodies appear equal. A beta sent on only one of the two requests can trigger the very message used for a body difference, so both requests need the same betas. Thinking blocks are the second thing to check: confirm that application code didn't remove them before the retry was sent.